Ramp Router gives businesses access to both open and closed AI models through one integration, according to its listing in the Claude Marketplace. The access covers the models that Ramp Router supports. A business using it connects once to the router instead of building a separate connection for each model provider that it wants to use.